**Q: New to this. The MCP server I want to use just gave me a personal access token, with no OAuth at all. Can a Claude API vault store that?**

Yes, use a `static_bearer` credential. It is the type for an MCP (Model Context Protocol) server that authenticates with a fixed token, such as an API key or a personal access token. Create it with the beta endpoint `POST /v1/vaults/{vault_id}/credentials` and supply two required fields in `auth`. `token` is the bearer token to send to the MCP server, 1 to 8192 characters with no control characters. `mcp_server_url` is the server's URL.

```json
{
  "auth": {
    "type": "static_bearer",
    "token": "YOUR_PERSONAL_ACCESS_TOKEN",
    "mcp_server_url": "https://mcp.example.com"
  }
}
```